**540 hours, 88% and 98%: figures from a Claude pilot**

More than 540 hours saved in one month across 29 tracked tasks, an 88% average reduction in time on tracked tasks, and faster workflows reported by 98% of users are three results from the same survey. It reached 42 users on 13 teams. The survey was the midline survey of the Claude pilot at Prosper Global, a global humanitarian organization, and the numbers appear in the Claude customer story about it.